**Briefing: what Claude contributed to the Tahoe Lead Removal Project**

*Subject.* Anthropic's Claude Enterprise case study of the Tahoe Lead Removal Project covers a small community group in North America and files it under "Beneficial Deployments." By the case study's account, the group analyzed decades of technical documentation and regulatory requirements with Claude, showed that the community was ready, and convinced AT&T to take six miles of toxic lead cable out of Lake Tahoe.

*Permitting.* Seven regulatory agencies were involved. The case study reports that the group generated environmental reports with Claude that were used in the permitting process across all seven, and that Claude helped synthesize the agencies' requirements into comprehensive permit applications showing that removal was feasible.

*Public support.* The project collected 832 petition signatures as evidence of broad community backing. Claude helped turn complex technical information into accessible materials for public engagement and petition drives.

*Time and cost.* Building the research foundation took weeks, according to Anthropic. The case study states that analyzing the historical Bell Systems documents and preparing the permit applications would have taken months by hand, and that hiring professionals for the job would have been prohibitively expensive.

*Accuracy requirement.* Project organizer Evan Dreyer said the analysis had to stay fully objective "since any inaccuracies could expose us to legal challenges." He added: "Claude's capabilities were transformative for creating defensible, fact-based research."